"How big does the database limit have to be?" asks the engineer behind a bike-share operator's maintenance-triage agent. She runs two agent servers on Kubernetes behind a connection pooler and has to change how they reach the database before an upgrade.

Her pooler is PgBouncer in transaction mode, which self-hosted Claude Managed Agents servers should leave before upgrading to 0.20.0. Two routes exist: connect the servers directly to the database, or keep PgBouncer and change it to session mode.

Both routes begin with capacity. In the database and in any pool, allow this many connections:

| Platform | Connections for each server |
| --- | --- |
| Docker Compose | 29 |
| Kubernetes | 58 |

Her two Kubernetes servers therefore need 116. Requests can fail while she switches, so she should choose a quiet time, perhaps when few riders are reporting faults.